Elicit is a plugin listed on the Claude marketplace, at claude.com/marketplace/plugins/elicit. Its purpose, as the listing puts it, is to "Search and analyze scientific papers." The listing page offers an "Add to Claude" button, so a user can add the plugin to Claude and work with the scientific literature through it.